**Q: My plan for tuning Claude's effort setting is to run the whole test set at one level in the morning and at another after lunch. Any problem with that?**

Half of the plan is right. Sweeping effort levels on an eval is how you find the level that suits a workload on the Claude API, effort being the setting for how many tokens the model spends.

The schedule needs changing if you are measuring seconds. Latency depends on traffic load, time of day and the network as well as on the model and workload, so a morning block and an afternoon block can differ for reasons unrelated to effort. Interleave the levels in time, alternating among them throughout the run, instead of completing one level before starting the next.